Two different chores sit on a freelance web developer's list, and he suspects that Claude Code should not repeat its work the same way for both. He wonders whether there is more than one way to set up that kind of repetition, and how he would pick between them.

According to Anthropic's webinar "Startup Builds: Getting Started with Loops," Claude Code has four loop patterns. The session, led by Mark Nowicki of Anthropic's Applied AI team, runs through all four types to show how each one works and what each is used for. Its description says the choice depends on the task, promising to cover "which one to reach for based on the job in front of you." The developer can watch it on demand on claude.com with his two chores in mind.